Looking up a case, updating it, inspecting an agent and changing that agent are all tasks that can be done from Claude by a user of Taktile, the decision platform for financial services. The cases belong to Taktile's Case Management, and the agents are the user's Taktile Agents. Both sets of actions are listed among the things a user can do with the Taktile connector for Claude.